**If my settings file doesn't make it into the new Compose directory during a self-hosted Claude Managed Agents upgrade, the server will complain, right?**

It won't. Without your `compose.config.yaml`, the server starts with default settings and gives no warning.

Watch for this when you rerun `keep-names.sh`, the script that records database and volume names in `.env`, because it failed or never ran the first time. In that case, copy the settings file too, from the old Compose directory:

```bash
cp compose.config.yaml "<new-directory>/"
```

Replace `<new-directory>` with the full path of the new Compose directory. The copy overwrites the file there, so redo any edits you had made to it for the new release.